`wchar_t*` and `std::wstring` are the C++ string types that the partner-built Zoom plugin's chat example recommends for proper Unicode support in Zoom Windows Meeting SDK chat. The advice appears in the example's list of common pitfalls. Its sample code follows the same approach, with helper functions that accept `const wchar_t*` messages and callers that pass wide literals written with the `L` prefix.

```cpp
void sendMessageToAll(const wchar_t* message);

sendMessageToAll(L"Hello everyone! Bot has joined the meeting.");
```